Filesystem isolation in Claude Code's sandboxed bash tool allows read and write access to the current working directory but blocks the modification of any files outside it. Anthropic described this behavior on October 8, 2025, when it introduced the tool. The boundary is configurable: users can choose to allow or disallow specific file paths. It is one of two boundaries that the sandbox enforces, the other being network isolation.